**We use Claude Models on Google Cloud (Anthropic managed). Can I drop in the `ant` CLI worker or the Python `EnvironmentWorker` for self-hosted Managed Agents sandboxes?**

Use neither of them there. With Claude Models on Google Cloud (Anthropic managed), implement your own worker in place of the `ant` CLI worker or an SDK worker such as `EnvironmentWorker`.

A custom worker for this beta feature calls the Environments Work endpoints directly and performs the duties of the SDK workers. Among them are acknowledging work items, sending heartbeats, downloading the agent's skills, running permitted tool calls, returning results, and stopping each item at the end. The worker source in the Python, TypeScript, and Go SDKs is still useful as a reference while you write it.